**Building a transcript view for Claude Opus 5.6 responses**

An interface that shows what Claude Opus 5.6 said and did should follow the sequence of the response's content blocks. It draws every `text` block and every non-empty `thinking` block, keeping the order in which the Messages API returned them. The text in those `thinking` blocks is a summary of reasoning or progress updates, requested through the `display` field. Because a summary differs from the words the model originally produced, keep it on the screen and don't use it for anything else.